# The three rules of Claude Code's `hipaa-default` mod

A mod is a Claude Code plugin whose behaviour lives in a hooks module. The `hipaa-default` mod ships inside Claude Code and is meant for an organization under HIPAA. It addresses a gap: when a mod makes its own call, or a settings hook makes one, that call is its author's code, and Claude Code does not hold it to the rules it holds the model to. The mod holds such calls to whatever an administrator blocked or denied, with an exception for code that is the organization's own.

All three rules hook the `tool.check` event, each under a different condition.

The first, `blocked-tool` (`hooks/rules/blocked-tool.ts`), acts where `ceiling` is `deny`. It refuses the call of a person's mod or of a built-in mod, by any road, and the call of a settings `mcp_tool` hook that is not known as the organization's. The refusal names the tool. A refused hook is skipped, and the call it guards goes on.

The second, `unread-ceiling`, acts where `isCeilingUnread` is set. It refuses the same callers when their call could not be matched against the deny rules in managed settings.

The third, `direct-call`, acts where `op` is set. It applies the first two rules to the file and process calls of a person's mod.

Outside these rules, calls pass untouched. A tool that is set to ask runs for a mod or a hook with nobody asked. The mod displays no card and calls nothing on `$`. Should one of its hooks fail, that hook's `.catch` refuses and passes the same callers.